**Talking to a Claude process on another machine**

A platform engineer named Sana has a Python service in one place and wants the Claude process it drives to run on a separate host. Launching that process locally as a child of her service doesn't suit the layout.

The Python Agent SDK offers `Transport`, an abstract base class for communicating with the Claude process over a custom channel, for example a remote connection instead of a local subprocess. She subclasses it, implements its abstract methods, and hands an instance to the optional `transport` parameter of `query()`.

`Transport` is a low-level internal API. Its interface may change in future releases, and custom implementations must be updated to match any such change, so Sana plans to recheck her class at each upgrade.

```python
from claude_agent_sdk import Transport, query


async def run(my_transport: Transport):
    async for message in query(prompt="Hello Claude", transport=my_transport):
        print(message)
```